Which set of instructions counts? A developer on a wedding-seating planner has two in front of her, both about moving the Anthropic Python SDK from 0.x to 1.x, and one step differs between them.

The two have different roles. The change list in the SDK's GitHub repository is the authoritative one; for Python it is `https://github.com/anthropics/anthropic-sdk-python/blob/main/MIGRATION.md`. The other is bundled with the claude-api skill at `{lang}/claude-api/sdk-upgrade.md`, where `{lang}` stands for the language, and it is the executable form of the same upgrade guidance.

When the two disagree, the repository guide wins. She can keep using the skill's bundled version to carry out the upgrade. For the one step in conflict, she follows what the repository guide says and checks the planner's code against the before/after code shown there.